`GET /v1/organizations/plugins`, the Plugins API call that lists a Claude Enterprise organization's plugin inventory, can return plugins that none of the organization's pipelines created. The reason is that pipelines are not the only way in: members and administrators are both able to add plugins in claude.ai. Automation built on the list should not assume that each entry traces back to one of its own uploads.